Request headers, fixed values that Claude sends on every request to a custom connector's MCP server, fit services that accept one fixed credential. An internal tool and a service account are typical cases. On a Team or Enterprise plan, the credential is used by everyone in the organization. When each person has to sign in with an account of their own, OAuth is the method to use instead.